**Q: Zoho Books is connected, so I shouldn't have to upload anything for the close, should I?**

A: You still have to supply two things. Even with Zoho Books connected, the `month-end-prep` skill in Anthropic's Small Business plugin asks for the Profit and Loss export and a bank statement. The connector has no report endpoint, so it cannot provide the P&L, and it has no bank-transaction feed. What the connector does provide is the register (the invoices, expenses and purchase orders) and the uncategorised count. If Zoho Books is not connected at all, the skill also asks for the Account Transactions export, in addition to the Profit and Loss export and the statement.